**Q: Blank page problem. Fastest way to get a first CLAUDE.md?**

Open Claude Code in your repo and run:

```
/init
```

Claude looks at what is in the repo and generates a starting CLAUDE.md from what it finds. CLAUDE.md is the context file that Claude reads at the beginning of every session, covering things like commands, conventions and architecture.

Treat the output as a draft. The next step is to cut it down to what a new joiner would need on day one, and then check it into Git at the repo root so the whole team shares one version.